Test content should be harmless when a platform checks its setup under a customer's user profile ID, since Anthropic counts those Claude API requests as belonging to that customer. This applies to the verification step for Enterprise Frontier Safeguards (EFS) in the case where the bucket is held by the platform. The trial traffic goes to the workspace that has EFS turned on.